Exploring part of a chart that Claude generated works differently depending on where the conversation takes place. In chat, a click inside the visual can send Claude a prompt such as "drill into Q3" without any typing. In Cowork, the same follow-up question must be typed, because that shortcut hasn't arrived there yet. The chat behavior is called click-to-follow-up, and it applies to custom visuals, a beta feature of Claude on web and desktop.